# How Outreach Gets Written and Sent in grow-pipeline

Step 3 of `grow-pipeline`, a skill in Anthropic's Small Business plugin, hands an approved prospect list to the `outreach-composer` skill. The step proceeds as follows.

1. **Establish the voice.** The inputs are the ranked prospects, their reasons, and the shared voice profile that describes the owner's writing. A missing profile is built first, from 15 to 30 messages the owner has sent.
2. **Draft a sequence for each prospect.** The opening message is kept under 120 words, and no touch is included without a fresh reason to exist. The drafts are run against what the skill calls the slop test before the owner sees them.
3. **Review and edit.** The owner reads the first message in full and skims the shape of the others. Edits are expected, and each one is folded into the voice profile so the same fix is not needed twice.
4. **Separate the inferred addresses.** Prospects whose email address was inferred rather than verified are flagged and approved as their own group. The skill's reason is that bounces at volume harm the owner's sending domain for months, and the harm reaches mail to real customers.
5. **Approve the batch.** Nothing is sent without an explicit yes for that particular batch. The request names the number of messages, the recipients, the schedule and the sending account.
6. **Handle follow-ups as a separate decision.** Approving message one does not approve what comes after it, so follow-ups are confirmed on their own or remain drafts.

When no mail connector is present, the entire step runs draft-only, and the messages are formatted so that they can be pasted anywhere.